"Migrate a pattern across the codebase" and "Find and update copy across the codebase" are Claude Code prompt library entries that ask for every affected spot to be found before edits begin. The migration prompt:

```text
migrate everything from the old logging API to the structured logger: identify every place that needs to change, then make the changes
```

The copy prompt also asks to see each match in context and excludes some files:

```text
find every place we say "Sign up free" or a close variant, show me each one in context, then update them all to "Start free trial". leave tests and the changelog alone
```